# Code review: a Claude Code plugin manifest before release

A contributor asks for a review of this `plugin.json`, the manifest of a Claude Code plugin:

```json
{
  "name": "Deploy Helper",
  "version": "1.0.0",
  "description": "Helps with deploys",
  "homepage": "see our wiki"
}
```

**`name`.** Change it to `deploy-helper`. `claude plugin validate` warns on anything that isn't kebab-case. Fix this before the first release, because users will install, enable, and configure the plugin as `name@marketplace`, which makes the name effectively permanent. The text "Deploy Helper" belongs in `displayName`, the label users see.

**`homepage`.** The value must parse as a URL, and "see our wiki" does not.

**Missing metadata.** Users also see `author` and `repository`, so add both beside `description` and `homepage`. The plugin root needs a `README.md` too.

**Paths.** As components are added, start each component path with `./`, since validation reports those that don't. Hook commands and MCP server configs follow a different convention: inside them, refer to the plugin's files as `${CLAUDE_PLUGIN_ROOT}/...`.

The revised fields look like this, with `author` and `repository` still to be filled in:

```json
{
  "name": "deploy-helper",
  "displayName": "Deploy Helper",
  "version": "1.0.0",
  "description": "Helps with deploys",
  "homepage": "https://example.com/deploy-helper"
}
```

**CI.** Add this check, which prints `✔ Validation passed` when clean:

```bash
claude plugin validate --strict ./your-plugin
```

With `--strict`, warnings such as an unknown manifest field or a missing `version` also fail the run with exit code 1. This manifest sets `version`, so keep the flag. An author who deliberately omits `version` should drop it.